**Q: We've tuned our prompt a few times on one hard task and I figured that's about all a team can do. Is there an example of what else improves results?**

Prompt wording is only one of several steps. Claude Academy's tutorial "Building AI-fluent organizations" follows one demanding task over fifty attempts and tracks task success, or how often the task comes out right. Success first climbs as the team refines the prompt language and adds a skill so that output formatting runs reliably. It climbs again when the team adds a rubric so the AI checks its own work, and adds adversarial checks for extra validation. The example illustrates that task success rises as people use more tools and strategies.